Freedom Forever's permit email agent, which runs on Claude Agent SDK, uncovered a backlog when the solar installer used it for a backfill of older messages. It found emails that had been sitting unprocessed for an average of three weeks. A couple dozen customers were waiting for action on permits that would let their installations proceed. According to Anthropic's case study, the agent identified these cases and moved the projects forward.